A trademark associate set up an AI assistant for her firm's IP work last week, and a cease-and-desist draft came back more forceful than she would send. She wonders whether to start over.

The ip-legal plugin in Anthropic's claude-for-legal repository anticipates this. Its cold-start-interview skill interviews the user and writes a practice profile, a plain text file describing how the practice works. The skill tells Claude to close, after writing that profile, with a note titled "Your practice profile learns." The note says the profile gets better as the plugins are used, and adds: "When a skill's output feels off, that's usually a position to tune. The output will tell you which one."

By that account, the associate usually does not need a fresh start. She looks at which position the output points to and adjusts it in `~/.claude/plugins/config/claude-for-legal/ip-legal/CLAUDE.md`.